Closing sockets and cleaning up is the final job of an app that streams media from Zoom over RTMS. The app holds a signaling WebSocket and a media WebSocket during the stream, and it needs a cue to shut them. According to the partner-built Zoom plugin for Claude (anthropics/knowledge-work-plugins), that cue is the stop event for the meeting, webinar or Video SDK session, whose name ends in `.rtms_stopped`.